**Seeing inside a slow MCP tool call**

A research assistant for a library searches the catalog through an MCP server. Some searches are slow, and the developer wants the server's internal steps in the same trace as the Claude request.

OpenTelemetry tracing in the Anthropic SDK makes this possible. During a call to an MCP tool, the SDK's tool span, its record of that tool use, is the current span. If the MCP client library passes the trace context to the server in `_meta`, a server that reads the value can attach its own spans beneath that tool span.

Client libraries differ here. The Python `mcp` package sends the context from version 2.0 onward, and the C# `ModelContextProtocol` package sends it too. The MCP SDKs for TypeScript, Go, Java, Ruby, and PHP do not send it by themselves. A Python developer should confirm that `mcp` is 2.0 or later and that the server reads `_meta`.